**How to install and schedule axt-verify for an Access Transparency log**

On Claude Platform, an organization with Access Transparency enabled (available to eligible customers) gets a transparency log, currently in beta. This signed, append-only record of its Access Transparency events is read through the Compliance API. `axt-verify` is Anthropic's open-source program for checking that log. It ships as one Go binary and runs on machines you control.

1. Install it with Go 1.27 or newer.
2. Copy your organization UUID from the Claude Console.
3. Put your Compliance Access Key in the `ANTHROPIC_COMPLIANCE_ACCESS_KEY` environment variable. No flag or file is accepted for the key.
4. Schedule the `run` command at least once a day. An hourly schedule is reasonable.

```bash
go install github.com/anthropics/axt-verify/cmd/axt-verify@latest

export ANTHROPIC_COMPLIANCE_ACCESS_KEY="<your Compliance Access Key>"
axt-verify --org 25f6429a-3293-49bf-afed-cb312911554b \
  --state /var/lib/axt-verify/25f6429a-3293-49bf-afed-cb312911554b.state \
  run
```

The `--org` value determines the origin, the fixed string that names your log. A checkpoint (the signed statement committing to every log entry so far) is rejected if its origin line differs from the one derived from `--org`. If you hold a parent-organization key, schedule a separate copy for every child organization, giving each its own `--org` and `--state` file. Take the child UUIDs from the Console as well, and never from the Compliance API responses under verification.

There is no step for fetching a trusted signing key. One or more of Anthropic's published log signing keys are built into each release, so the tool never asks the API which key to trust. A key rotation therefore means an upgrade: on the switch date, move to the release carrying the new key.

Teams that need their own verifier can write one on a tlog-tiles library that supports ECDSA note keys.